**Telling which plugin a Claude Code command comes from**

To see which plugin provides a given slash command, a Claude Code user can run `/help`, where plugin commands carry their plugin's name beside them. Working back from the listing to the file is also direct, since a command is named after its Markdown file: an entry reading `/foo (plugin:plugin-name)` corresponds to `commands/foo.md` inside the plugin called `plugin-name`. The plugin-dev plugin's command-development reference documents this marker as the "(plugin:plugin-name)" label.